An organization can stop Claude Code from running sessions on users' own devices in Claude Desktop while leaving cloud sessions and SSH sessions to other hosts open. The control exists from Claude Desktop v1.37937.0, and only managed settings are read for it. Teams on server-managed settings put it there and in the computer's managed settings too. It is the JSON boolean `true` on `disableDesktopLocalSessions`:

```json
{ "disableDesktopLocalSessions": true }
```